**I want a very long answer from Claude. Can't I just raise `max_tokens` on a normal request and wait?**

That's the pattern to avoid. A non-streaming Claude API request with a large `max_tokens` can leave you waiting on an idle connection. Some networks cut idle connections, and how long they wait before doing so varies. When that happens, your request can fail or time out, and Anthropic's response never reaches you.

For long-running work, and above all for requests that run past 10 minutes, consider one of two alternatives. The streaming Messages API delivers the response as a stream of events. The Message Batches API lets you poll for results. Pair any large `max_tokens` value with one of them.